To manage an Anthropic Workspace as code, a Terraform configuration needs to supply only the Workspace's name, as a String in the `name` argument. Data residency, deletion protection, a Console color, an encryption key, tags and a user profile can be added through the optional arguments `data_residency`, `deletion_protection`, `display_color`, `external_key_id`, `tags` and `user_profile_id`. All of these belong to the `anthropic_workspace` resource of the Anthropic Terraform provider, a public beta published under `source = "anthropics/anthropic"`.